Shared hosting and dedicated servers are described in one sprawling paragraph of a web host's support prompt, which makes updates to either product awkward. Anthropic's customer support agent guide gives each product its own triple-quoted Python constant wrapped in `<static_context>` tags. In the example for Claude Opus 5.6, car insurance and electric car insurance are separate, and the car block reads:

```python
STATIC_CAR_INSURANCE = """
<static_context>
Car Insurance Coverage:
Acme's car insurance policies typically cover:
1. Liability coverage: Pays for bodily injury and property damage you cause to others.
2. Collision coverage: Pays for damage to your car in an accident.
3. Comprehensive coverage: Pays for damage to your car from non-collision incidents.
4. Medical payments coverage: Pays for medical expenses after an accident.
5. Uninsured/underinsured motorist coverage: Protects you if you're hit by a driver with insufficient insurance.

Optional coverages include:
- Rental car reimbursement
- Roadside assistance
- New car replacement
</static_context>
"""
```

Five standard coverages are numbered and three optional ones are bulleted. Splitting a prompt into parts lets a developer adjust one part quickly, so the web host would write one such constant per product, with included features and add-ons listed apart.